Working out what one task cost on the Claude API means adding up every request the task made, with five rates applied per request. Output and uncached input each have a price. Writing to the prompt cache bills at 2x the input price for the 1-hour duration and 1.25x for the 5-minute duration, while the cache-read price differs by model. The aggregate is available from the Usage and Cost Analytics API, and the per-request counts are in each response's `usage`.